**Q: I keep raw data on one tab and my comps table on another. What formulas does the comps-analysis skill suggest for pulling values across and displaying them nicely?**

In the comps-analysis skill from Anthropic's financial-services repository, the formula reference covers both needs:

```excel
='Sheet1'!B7             // Reference another sheet
=VLOOKUP(A7, Table1, 2)  // Lookup from data table
=INDEX(MATCH())          // Advanced lookup
=TEXT(B7, "0.0%")        // Format as percentage
=TEXT(C7, "#,##0")       // Thousands separator
```

The first line reads cell B7 from another sheet, and `VLOOKUP` looks a value up from a data table. For advanced lookups the skill points to `INDEX` with `MATCH`, shown only as a skeleton without arguments. The two `TEXT` formulas handle display: one formats a value as a percentage, and the other adds a thousands separator.